`tool_use`, `tool_result` and `is_error` are the three identifiers at the center of handling tool calls on Claude Platform. An application parses `tool_use` blocks, which represent Claude's calls to tools. It formats `tool_result` responses to report what those tools produced. It handles errors with `is_error`. The beta tool runner in Anthropic's SDKs is the alternative to handling tool calls and tool results manually, and it also takes care of error wrapping.